Can the user answer without scrolling? That test decides whether Claude has put too many questions into one turn of setup. The limit is 2-3 answerable prompts with subparts counted, so a five-part question already counts as five. Structured tap-through questions are favored where possible, since they need no scrolling or typing. These batch-size rules are set by the `legal-builder-hub` cold-start-interview skill in Anthropic's claude-for-legal repository.